**We retype the same journal entries each month and rebuild our reconciliations from a blank sheet. What does Anthropic's close-management skill say to do about that?**

Both habits appear among the common bottlenecks in the close-management skill of Anthropic's finance plugin. The manual journal entry bottleneck has its root cause in recurring entries being prepared by hand each month, and the skill's solution is to automate standard recurring entries in the ERP system. Slow reconciliations are attributed to starting from scratch each month. For those, the skill says to implement continuous or rolling reconciliation, so the work is carried out during the month and does not all wait for month-end.